**Frequently asked questions: forwarding credentials to self-hosted workers in Claude Managed Agents**

These answers apply to self-hosted sandboxes in Claude Managed Agents, which is in beta under the header `managed-agents-2026-04-01`. A worker is the process that runs a session's tool calls, and a work item is what gets claimed from the environment's queue.

*Which credential arrives with a work item?*
A claimed work item can include a `secret` (`Secret` in C# and Go). Anthropic issues it for that one session. If the item has one, the worker running the session authenticates with it. Mounting memory stores requires it too.

*Do I always have to handle the secret myself?*
No. If one process both claims and runs sessions, it hands the secret along without your help. `EnvironmentWorker` with `run()` (`Run()` in Go) works this way, as does `ant beta:worker poll` when `--on-work` is absent. Forwarding becomes your job only when your code stands between the claim and the worker.

*Where is the secret when I use `ant beta:worker poll --on-work`?*
The CLI writes the work item as JSON to your script's standard input, and the value is in the `secret` field. Set it as `ANTHROPIC_WORK_SECRET` in the environment of the sandbox for that session, and of no other sandbox:

```bash
ANTHROPIC_WORK_SECRET="$(jq -r '.secret // empty')"
export ANTHROPIC_WORK_SECRET
```

*Where is it when I use an SDK poller?*
With `work.poller()` in Python, `new WorkPoller()` in TypeScript, or `environments.NewWorkPoller()` in Go, read the `secret` field (`Secret` in Go) of each claimed item. Two routes lead to the worker. One is `ANTHROPIC_WORK_SECRET` in that session's sandbox. The other is an argument: `work_secret` to `handle_item()` in Python, `workSecret` to `handleItem()` in TypeScript, or `WorkSecret` to `HandleItem()` in Go.